**Q: Does Anthropic publish any guidance on how to write the system prompt for an agent in a Claude Code plugin?**

Yes. Anthropic's claude-plugins-official GitHub repository contains the plugin-dev toolkit, a set of seven skills for building Claude Code plugins. One of them, agent-development, covers creating autonomous agents, and it includes a reference file titled "System Prompt Design Patterns". The file describes itself as a "Complete guide to writing effective agent system prompts that enable autonomous, high-quality operation." It sets out a core structure for every agent system prompt and then gives fill-in templates for different kinds of agents. Its path in the repository is:

```
plugins/plugin-dev/skills/agent-development/references/system-prompt-design.md
```